**Where do `anthropic.` and `toolrunner.` come from?**

Go code for the beta tool runner uses two package prefixes, as in these names:

```go
anthropic.BetaToolRunnerParams
toolrunner.NewBetaToolFromJSONSchema
```

Each prefix has its own import in the Anthropic Go SDK, and both paths include a version segment that is easy to omit. The types with the first prefix come from `github.com/anthropics/anthropic-sdk-go/v2`. The tool-building helper with the second prefix comes from one level deeper, `github.com/anthropics/anthropic-sdk-go/v2/toolrunner`, where `/v2` precedes the subpackage name.